A programming course platform wants to show students example solutions similar to their own submissions, then have Claude explain the differences. Nothing is indexed yet, and the vector store's plan leaves little room, so the developer has sketched a separate compression step to run after each API call.

That step is unnecessary. Anthropic has no embedding model, and Voyage AI by MongoDB, one outside provider, offers `voyage-code-4` for code retrieval. Voyage AI models that support multiple output dimensions, this one included, generate Matryoshka embeddings: Matryoshka learning places coarse-to-fine representations within a single vector. Passing `output_dimension` returns shorter vectors straight from the API. For `voyage-code-4`, the default is 1024, with 256, 512 and 2048 also available. In Python:

```python
import voyageai

vo = voyageai.Client()
embd = vo.embed(
    ["def add(a, b): return a + b"],
    model="voyage-code-4",
    input_type="document",
    output_dimension=256,
).embeddings
```